**Q: I've always assumed early stopping means something went wrong with safety. Does the FDA protocol template in Anthropic's clinical-trial-protocol skill only list harm as grounds?**

A: No, risk is one of six circumstances in the example text of Section 10.1.2 of FDA-Clinical-Protocol-Template.md, and the template says the circumstances that may warrant termination or suspension "include, but are not limited to" these:

- Determination of unexpected, significant, or unacceptable risk to participants
- Demonstration of efficacy that would warrant stopping
- Insufficient compliance to protocol requirements
- Data that are not sufficiently complete and/or evaluable
- Determination that the primary endpoint has been met
- Determination of futility

So demonstrated efficacy or a met primary endpoint can also warrant stopping. The list is example text, offered as a guide to customize.